# Worked example: reading a Zoom whiteboard from its URL

A developer has installed the partner-built Zoom plugin for Claude from anthropics/knowledge-work-plugins and wants to read one whiteboard through the bundled Zoom Whiteboard MCP (Model Context Protocol) connector. The plugin's `zoom-mcp/whiteboard` skill lays out a three-step read workflow, followed here.

**Step 1: supply a user OAuth token with the Whiteboard read scopes.** The skill identifies user OAuth with Whiteboard scopes as the verified working path for `list_whiteboards` and `get_a_whiteboard`, the two tools this job needs. The connector expects the token in `ZOOM_WHITEBOARD_MCP_ACCESS_TOKEN`:

```bash
export ZOOM_WHITEBOARD_MCP_ACCESS_TOKEN="your_zoom_user_oauth_access_token"
```

**Step 2: call `list_whiteboards`.** This call discovers the accessible whiteboards and confirms the correct `whiteboard_id`. The developer has this link to the board:

```text
https://us05whiteboard.zoom.us/wb/db/6iktP8hJT3e5qaCuwFuAGg/p/180968285929472
```

The link holds two identifiers. The segment following `/wb/db/`, here `6iktP8hJT3e5qaCuwFuAGg`, is the `whiteboard_id`. The number following `/p/`, here `180968285929472`, is a page/subresource id and is not the value that Whiteboard MCP uses to identify the board. The developer therefore looks for `6iktP8hJT3e5qaCuwFuAGg` when confirming the ID with `list_whiteboards`.

**Step 3: call `get_a_whiteboard`.** The `whiteboard_id` passed to this tool is the one confirmed in step 2, `6iktP8hJT3e5qaCuwFuAGg`.